A developer exposing a retailer's tools through an MCP server notices that a tool he switched off is not registered, and that the `status` argument is missing from the others. He suspects a bug.

Both omissions are intended in Anthropic's anthropics/commerce-agents repository. `mcp_server.py`, in the `commerce_common` package, holds the MCP servers' shared plumbing. Its `registrar` leaves out switched-off tools and the `status` argument. The module also holds the loopback bind guard, and it needs the `mcp` package.

A sibling module does the comparable job for the Claude Agent SDK. `agent_sdk.py` holds the SDK runtimes' shared plumbing and its `round_closes_turn` hook, and it needs `claude-agent-sdk`.

Each of the two modules has its own dependency: `mcp` for `mcp_server.py` and `claude-agent-sdk` for `agent_sdk.py`. He confirms the behavior he saw by reading `registrar`.